A Claude for Government tenant ID has the form `umb_` followed by a lowercase UUID with dashes:

```text
umb_00000000-0000-4000-8000-000000000000
```

When the ID is listed in the `Anthropic-Allowed-Tenant-Ids` header, which a proxy injects to apply tenant restrictions, the `umb_` prefix is optional. The casing of the UUID is not flexible: it must be lowercase, and an uppercase or mixed-case value is rejected as invalid.